Context is spent only when a task needs the information: that is the aim of how Claude handles an Agent Skill, a directory of instructions, code and reference materials. Since the Skill is stored on a filesystem, its material can stay there instead of being loaded all at once at the beginning. The three content types that a Skill may contain therefore arrive at different moments, stage by stage. The name for this behavior is progressive disclosure.